**Comparing a notebook before and after Claude edits it (TypeScript Agent SDK)**

To compare both versions of a notebook that Claude changed, a TypeScript Agent SDK app reads `original_file` and `updated_file` from the tool result. The same result always includes `notebook_path`, `new_source`, `language`, `edit_mode` and `cell_type`, which is `"code"` or `"markdown"`. Four fields may be missing: `old_source`, `cell_id`, `error` and `old_cell_type`, whose values are `"code"`, `"markdown"` or `"raw"`. This result comes from the `NotebookEdit` tool, and its type is `NotebookEditOutput`.